**How the Claude API knows which model wrote earlier reasoning**

A conversation history can hold reasoning from several Claude models, for example one turn from Claude Opus 5 and the next from Claude Fable 5.1. To decide whether the current model can read a replayed piece of reasoning, the Claude API needs to know its origin. That information travels with each `thinking` block. The identity of the producing model is recorded together with a record of the conversation and the thinking block that came before, and all three are recorded by the block's `signature`.